**Cowork can be off after the HIPAA configuration is applied**

An organization may find Cowork switched off right after its Primary Owner applies the HIPAA configuration, whether that is the unified version or the earlier (local mode) version. Applying the configuration can have this effect. For that reason, the first step in confirming the setup for Cowork in Claude Desktop is to ask an Owner to visit **Organization settings > Cowork** (`claude.ai/admin-settings/cowork`). There the Owner verifies that the toggle named **Enable for your organization** is in the on position.